# Questions and answers on the `fixtures/` directory of anthropics/anthropic-sdk-php

These notes are for developers reading the test cases for the streaming accumulator in the Anthropic SDK for PHP. The accumulator is the code that combines streamed events into one message.

**Are the fixture files specific to PHP?**
No. According to `fixtures/README.md`, the shared accumulator snapshot fixtures are byte-identical across every Anthropic SDK.

**How does an expected message express a missing value?**
It uses `null`. Tests check that the expected message is a deep subset of the accumulated one, and in that check an expected `null` acts as a wildcard. It accepts any encoding of "no value", whether that is JSON null, a key that is absent, or a language's zero value.

**Do the tests run the accumulator in isolation?**
They run more than the accumulator. Each case includes a `<case>.txt` file containing a captured HTTP streaming response. Tests replay it through a mock transport, and the SDK's real streaming entrypoint consumes it. HTTP handling, SSE (server-sent events) decoding, the stream wrapper, response headers, and accumulation are all exercised along the way.

**Is there a helper package for the assertions?**
Not yet. The `util/` directory is a placeholder holding only a stub for now, and the API of the upcoming assertion-helper package is under design. The package is planned to handle case discovery, capture parsing, and the deep-subset assertions that the primary tests will use.